After two weeks of assembling a dated list of every email and meeting in a supplier dispute, a junior litigator is asked by the head of litigation, "So what can we actually prove?" The list shows what happened when, but it does not answer that question.

The `/claim-chart` skill in Anthropic's claude-for-legal `litigation-legal` plugin separates the two documents. The output of `litigation-legal:chronology` is the timeline. The element chart is the proof matrix: it sets out the elements of a cause of action or defense and maps pin-cited evidence to each. The earlier work carries over, because the skill notes that a chronology entry often becomes a cell's evidence cite.

To build the matrix, the litigator runs `/claim-chart --civil` and names the cause of action and the side, both of which civil mode requires. The gap list is the priority output.